Claude Platform on AWS accepts more beta headers for fallback credit than the two Amazon Bedrock offerings do. All three take `fallback-credit-2026-07-01` or `fallback-credit-2026-06-01`. Claude Platform on AWS alone adds `server-side-fallback-2026-07-01` and `server-side-fallback-2026-06-01` as alternatives, and these are absent from the options for Amazon Bedrock and Amazon Bedrock (bedrock-runtime). Fallback credit, a beta on the Messages API, uses a token from a refusal to lower the cost of retrying that request on another model.